Lars writes tests for a billing dashboard and needs a realistic fixture for a customer record, because his hand-made mock uses guessed values like `"type": "user"` and a plain date without a time.

He can copy from the example response of Get User Profile, the beta Claude API endpoint that fetches a user profile (the record of an entity a platform serves) by ID. An excerpt of its 200 response:

```json
{
  "access_type": "application",
  "created_at": "2026-03-15T10:00:00Z",
  "enforcement_actions": [],
  "enforcement_status": "unrestricted",
  "type": "user_profile",
  "updated_at": "2026-03-15T10:00:00Z"
}
```

The `type` is `"user_profile"`, and the example's `access_type` is `"application"`. Its `enforcement_status` reads `"unrestricted"`, with an empty array for `enforcement_actions`. Both `created_at` and `updated_at` are full timestamp strings. These are the values of one example profile, which Lars uses as his baseline fixture.